Who fetches the documents when a language model such as Claude answers from an external knowledge base? It does not have to be the model, which may simply receive the retrieved data along with the query. A second arrangement is possible, in which the model performs the lookup through tool use with a retrieval function. In both cases the data is retrieved at runtime and guides the output, and both fall under retrieval augmented generation (RAG).